**We run Claude Code on a dozen dev machines. How do I find out from the telemetry which box a session ran on?**

Turn on `OTEL_RESOURCE_INCLUDE_HOST`. With the value `1`, Claude Code adds two OpenTelemetry resource attributes: `host.name` with the machine's name and `host.id` with its ID. Both are excluded by default.

```json
{
  "env": {
    "OTEL_RESOURCE_INCLUDE_HOST": "1"
  }
}
```

Two conditions apply. The machines need Claude Code v2.1.326 or later, and the variable has to come from the shell, user settings (`~/.claude/settings.json`), or managed settings. Putting it in a project's settings won't work, since Claude Code ignores this variable in project and local settings.